**What stays, and who keeps it: conversation state with async tools**

An async tool call on the Claude Messages API can stay open across turns and accept a late result, which is a result delivered later in the conversation. Several features that manage conversation state behave differently around such calls.

*Context editing keeps them for you.* The feature is supported, but `clear_tool_uses_20250919` doesn't touch an async call or any of its results. The call's end changes nothing in this respect.

*Threshold compaction asks you to keep them.* With compaction at a token threshold (the `compact_20260112` edit), an application can ordinarily discard the messages that precede a `compaction` block. The exception is an async call that was still running at the block. The earlier messages then have to stay so that the call can accept results, and they have to stay after the call ends as well. Separate compaction rules say when dropping becomes possible again.

*Message threads don't replace your own copy.* Threads are supported only with limits. A thread is short-lived, and a continue request that sends a result can return a 404 error with the code `thread_not_found`. Recovery means replaying the conversation from your copy in a new create request that includes the result.

*Other features that touch a conversation in progress* have their own status. Mid-conversation tool changes, meaning adding or withdrawing a tool, are supported. Server-side fallback is supported with limits. Inference hooks are available only to Claude Enterprise organizations.

For a storage layer, this means recording which calls were open at each `compaction` block and retaining a full copy of any conversation sent on a thread.